# Primary and small/fast models on Google Cloud's Agent Platform

Claude Code works with two model roles, a primary model and a small/fast model. The small/fast model handles background tasks, such as generating a title for the session. On Google Cloud's Agent Platform (formerly Vertex AI), when none of the `ANTHROPIC_DEFAULT_*_MODEL` pinning variables is set, the primary model is `claude-opus-5-6` and the small/fast model is `claude-sonnet-5-6`. In Claude Code releases before v2.1.332, both the small/fast model and the `sonnet` alias on Agent Platform were Sonnet 4.5.

The small/fast role normally goes to a Haiku-class model. Agent Platform is different because Haiku may not be enabled in every project or region, so Claude Code gives background work to the default Sonnet model there.

Selecting a primary model moves background tasks onto that model. Each of these counts as a selection:

* Choosing a model with `--model`, `ANTHROPIC_MODEL` or the `model` setting.
* Claude Code starting the session on the model named in `ANTHROPIC_DEFAULT_MODEL`.
* Setting `ANTHROPIC_DEFAULT_OPUS_MODEL` while leaving `ANTHROPIC_DEFAULT_SONNET_MODEL` unset. A project that steers its own Opus version may not have the built-in Sonnet model enabled.

Haiku carries background tasks when `ANTHROPIC_DEFAULT_HAIKU_MODEL` holds a model ID that the project can use, for example `claude-haiku-4-5@20251001`.

To use Haiku 5.5, run this shell command, which needs Claude Code v2.1.293 or later:

```bash
claude --model claude-haiku-5-5
```